**How would an executive reading one of these briefings know how solid the evidence is?**

The executive-briefing skill in Anthropic's claude-agent-sdk-demos repository tells Claude to always indicate a confidence level, and it defines three. HIGH CONFIDENCE applies when there are multiple reliable sources and verified data. MEDIUM CONFIDENCE means the sources are good but have some gaps. LOW CONFIDENCE marks limited data or emerging information. Because the instruction says "always", the label belongs in a briefing whether the research behind it is well verified or thin.